**Which percentile to read once the change is live**

Production timing logs for a Claude API workload can be summarized at any percentile, so a team that has just deployed a faster setup needs to know which one to look at. The answer is the percentile used when the setup was measured on the eval. Reading the logs there is the check that comes after cutover to a result chosen by a measured latency search.